# Keeping or dropping the history before a compaction block

Threshold compaction, a Claude Messages API beta (`compact-2026-01-12`, edit type `compact_20260112`), condenses older context into a `compaction` block. Whether a client may then discard the earlier messages depends on its tool calls and on whether it uses a message thread.

**Reasons to keep them.** An async tool call may still be running at the block, meaning its latest `tool_result` block has `status: "running"`. A client that trims to the block plus the last three messages has a second case to check: one of those three may hold a `tool_result` block for a call made before them. In both cases the calls need the original messages. The client keeps its list, appends the response, and continues the request.

**Effect on tokens.** Messages retained for a running call don't all return to the input count. When the block has a summary, only that call and its latest result among them count toward input tokens. Claude receives those two items, and the call takes its later results with or without a summary in the block.

**Effect on threads.** Retained history doesn't fit a message thread (beta `message-threads-2026-08-12`). A create request that keeps messages before a block with a summary is served but not stored as a thread. The response doesn't say so, and each continue request afterward returns a 404 error. The API also might skip storage if the block isn't in an `assistant` message with nothing before it, or if the request ends with an `assistant` message containing more than the block.

**Effect of dropping.** Once a later block has a summary and no call was running at it, all messages before it can go. Any `tool_addition` or `tool_removal` block among them is undone by the drop.